Hobbyists using a birdwatching journal want to log in with the Claude accounts they already have. The developer previously built organization linking for nature reserves that pay for their own usage and assumes the login records will have the same shape.

They are different links. In Claude Platform OAuth, a connection is the record of a link to your app, and it comes in two forms. A sign-in connection ties a person's Claude account to your app, which fits the individual birdwatcher. A customer's connection ties a Claude organization to one of your user profiles, the records in your own Claude organization that stand for customers, which fits the reserve.

Both have IDs that start with `ocon_`, so the journal should record which kind each row is. A sign-in connection's access token can't bill anyone. Claude Platform OAuth is a Beta Service and might not be suitable for production use.